Priya runs IT for a logistics company on Claude Enterprise. She has been typing the same monthly spending figure into sixty dispatcher accounts one by one, and she repeats the chore for every new hire.

A group spend limit removes that work. It assigns one per-user monthly spend limit to an entire group, and every member inherits it without individual setup. Priya goes to Organization settings > Usage > By group/tier and sets each group's limit to either a specific dollar amount or "Unlimited." The dispatchers can get a dollar amount while a small analytics team gets "Unlimited."

The figures she entered earlier need attention, because individual limits always override group limits, regardless of which is higher. An org-wide limit remains the hard ceiling. Channel work by Claude Tag (Claude in Slack, beta) bills to the organization's usage balance, so group limits don't cap it.